A plant installed a new machining center recently, and it has just stopped. The maintenance manager opens its record and finds nothing: no past work orders and no notes. Two older machines of the same model sit across the aisle.

The breakdown-diagnosis skill in Anthropic's Claude for Manufacturing plugin handles this by searching the failed asset first and then its siblings, the other assets of the same model, so a new machine with no history is not a dead end. When mining that history, it weights recency and symptom similarity. Much of the attention goes to close-out notes, the free text technicians write when finishing a work order. The skill calls these notes the highest-value input here and the least used anywhere. For the manager, the notes on the two older machines become the place to look.